If a command-line call to Claude Models on Google Cloud (Anthropic managed) halts with an error, look for Anthropic credentials left in the environment. Two known triggers are a partial set of federation variables and a named configuration profile that doesn't exist. When it's unclear which credential was chosen, read the output: with several credentials set, the `ant` CLI prints a note naming the one in use.